Yusuf maintains a tool that makes thumbnails from fitness classes held over Zoom. He already knows that some frames carry an angle of 90, 180 or 270 degrees, and he needs to know which direction to turn each one.

That angle comes from `GetRotation()` on a `YUVRawDataI420` frame in the Zoom Windows Meeting SDK. The raw video capture guide in the Zoom plugin for Claude maps it onto OpenCV's `cv::rotate`:

```cpp
cv::Mat RotateImage(cv::Mat& image, int rotation) {
    cv::Mat rotated;
    switch (rotation) {
        case 90:
            cv::rotate(image, rotated, cv::ROTATE_90_CLOCKWISE);
            break;
        case 180:
            cv::rotate(image, rotated, cv::ROTATE_180);
            break;
        case 270:
            cv::rotate(image, rotated, cv::ROTATE_90_COUNTERCLOCKWISE);
            break;
        default:
            rotated = image;
            break;
    }
    return rotated;
}
```

A value of 90 gets `cv::ROTATE_90_CLOCKWISE`, 180 gets `cv::ROTATE_180`, and 270 gets `cv::ROTATE_90_COUNTERCLOCKWISE`. Any other value, including 0 for normal orientation, falls to the default branch, which returns the image unchanged.